**We resell Claude access and also use it in-house. Which half of our traffic do user profiles cover?** Our company sells Claude API access to small agencies, and our own staff run plenty of requests too.

**Answer:** The reseller half is what they are designed for. A user profile on Claude Platform is a record that lets Anthropic separate one end customer's requests from yours and from other customers'. The feature is aimed at anyone who offers Claude in a product or service to people outside their own company, and resellers count, as do gateways and routers. The requests that your staff make for your organization's own usage don't need a user profile.